What should the alert for a parking-permit chatbot actually measure? Its developer polls the company's Amazon S3 bucket with the Python SDK's Admin API call:

```python
client = anthropic.Anthropic()

storage = client.beta.organization.external_storage.retrieve(
    "estrg_01SDCCSbTxrXDpWc1phhtcfK"
)

print(f"status: {storage.status.type}")
```

For customer-owned storage under Enterprise Frontier Safeguards (EFS, in beta on Claude Platform), that status isn't enough by itself, and a failure email shouldn't be awaited. The signal to watch is inside the bucket: new objects appearing under `slab/` or `safeguards-data/slab/` while requests are being sent. If traffic flows and objects stop arriving, investigate.

One case needs a different reading. When the storage destination (the bucket's registration) was selected for the workspace in the last few hours and nothing has arrived under either prefix, the change might not have taken effect yet.